Validate Plugin Marketplace Archive answers a successful request (HTTP 200) with a JSON report of nine top-level fields: `commit_sha`, `manifest_error`, `manifest_error_code`, `plugin_errors`, `plugin_warnings`, `ref`, `total_plugin_count`, `type` and `valid`. The `type` is always `"plugin_marketplace_validation_report"`. The report describes whether an uploaded marketplace `.zip` would synchronize into claude.ai, and it is not stored, so nothing in it can be retrieved later. This Plugins API endpoint is for Claude Enterprise organizations, not Claude Platform (Claude Console) organizations or those with HIPAA readiness enabled.